**Agent skills for MCP development**

Agent skills are portable instruction sets that give an AI coding assistant domain knowledge for a particular task. Applied to the Model Context Protocol (MCP), they capture the design decisions behind a server: which deployment model to use, which tool patterns to follow, and how to handle auth. An assistant equipped with such skills can question the developer about the use case and then scaffold an MCP server suited to the answers.